Version values come in different types within the `anthropic_beta_agent` data source of Anthropic's Terraform provider. For a predefined agent (a saved agent listed under `multiagent.multiagent_20261001.workflows.enabled.predefined_agents`), `version` is a Number, but for a skill it is a String. A skill entry pairs that String `version` with a String `skill_id`, both read-only. This pair is the same whether the entry appears under `skills.anthropic` or under `skills.custom`.